Yuki works on infrastructure and exported her Bedrock profile name in her shell startup file so that Claude Code would find it. Now every other AWS tool launched from that shell picks up the same profile, and a deployment script ran under the wrong one.

Claude Code settings files can hold environment variables such as `AWS_PROFILE`, which keeps them from leaking to other processes. When using Claude Code with Amazon Bedrock, Yuki removes the export from her shell file and places the variable in the `env` block of a settings file:

```json
{
  "env": {
    "AWS_PROFILE": "myprofile"
  }
}
```

She replaces `myprofile` with her Bedrock profile's name. Claude Code treats the profile named by `AWS_PROFILE` as the active one, and falls back to `default` only when the variable is unset. Her shell no longer exports the value, so the deployment script stops inheriting it from there.